# Worked example: approving Jane's request for a higher spend limit

An admin at a Claude Enterprise organization with usage credits enabled handles limit requests through the Claude Enterprise Admin API, which is in public beta. A spend limit increase request is a member's ask for a higher cap on usage credit spending. The admin's key holds `read:spend_limits` for the two lookups and `write:spend_limits` for the approval.

First, the admin lists what is waiting, up to 50 rows:

```bash
curl "https://api.anthropic.com/v1/organizations/spend_limit_increase_requests?status[]=pending&limit=50" \
  -H "x-api-key: $ANTHROPIC_ADMIN_KEY"
```

Leaving out `status[]` would return all statuses, and leaving out `limit` would give 20 rows (the allowed range is 1–1000). To see only Jane's requests, the admin could add `actor_ids[]` with her `user_...` ID. The `data` array arrives newest first, ordered by `created_at` descending, and omits requesters who have left the organization. Here `next_page` is null, so nothing remains to fetch through `page`.

Next, the admin opens Jane's request by its `slir_` ID:

```bash
curl "https://api.anthropic.com/v1/organizations/spend_limit_increase_requests/slir_01AbCdEfGhIjKlMnOpQrSt" \
  -H "x-api-key: $ANTHROPIC_ADMIN_KEY"
```

A 404 at this step would mean that the request isn't in this organization or that Jane is no longer a member. The object contains no requested amount, so choosing the figure falls to the admin, who settles on `"75000"` in minor units:

```bash
curl -X POST "https://api.anthropic.com/v1/organizations/spend_limit_increase_requests/slir_01AbCdEfGhIjKlMnOpQrSt/approve" \
  -H "x-api-key: $ANTHROPIC_ADMIN_KEY" \
  -H "content-type: application/json" \
  -d '{"amount": "75000"}'
```

The call writes a per-user limit for Jane and moves the request to `approved`. Its response adds a `spend_limit` field holding the SpendLimit that was written. Because the body omitted them, `period` took its default of `"monthly"` and `suppress_notification` stayed `false`, so Anthropic emails Jane about the approval.